Message threads need no expiry timer in client code. The Claude Messages API offers them in beta as a best-effort way of holding a conversation on the server, and a thread might last less or more than the expected 5 minutes. The dependable approach is to react to the result: send the continue request, and if it comes back as a 404 error with the code `thread_not_found`, replay by sending the full conversation with `system` and `tools` in a new create request.